`/employment-legal:investigation-add` is invoked with a matter name or slug, followed by data that the user pastes or attaches. The skill belongs to the Employment Counsel plugin in Anthropic's anthropics/claude-for-legal repository and adds that data to an open investigation log. Its argument hint reads `[matter name or slug, then paste or attach data]`. An invocation with pasted interview notes looks like this:

```
/employment-legal:investigation-add [matter name]
[paste interview notes]
```